**Q: I supervise students in a clinic. If we use Claude, can I control how much of the work it does so that the students still do their share?**

Yes, with the Legal Clinic plugin for Claude. Supervisors set what Anthropic calls a pedagogy dial, a setting that controls how much the plugin does versus how much the student does. The dial is set per practice area, so each area can have its own balance. Legal Clinic handles client intake, deadline tracking, case memos, and supervisor review queues. Anthropic states that the plugin is built within ABA Formal Op. 512, a formal opinion of the American Bar Association.